**Independent thread pausing under a shared budget**

Threads in a budgeted Claude Managed Agents (beta) multiagent session share a single cap, yet they do not all stop at the same instant. Each thread pauses on its own as the shared cap is reached. A paused thread shows the stop reason `budget_reached`, which means the session's list cost has hit its budget. Meanwhile a sibling thread whose model request was already in flight is allowed to finish that request.